**Two kinds of connector in a Slack channel (Claude Tag)**

In Claude Tag, Claude can reach outside services from a Slack channel in two ways. The difference between them is whose account does the reaching.

*Personal connectors* are the tools that a person adds to their own claude.ai account, such as a calendar or email. When someone asks for a task in a channel and the task needs one of their own tools, Claude can offer to use that person's connector. On the Team plan, personal connectors in channels are on for every organization, and an admin has nothing to set up.

Three rules tie a personal connector to its owner:

- **Approval.** Claude asks the owner before it starts using their connectors in a channel.
- **Access.** Claude works with the owner's permissions and reaches only what the owner's account can reach.
- **Attribution.** What Claude does is recorded under the owner's name.

*Claude Tag connectors* are attached to the channel by an admin. They sign in to each service with the account that the admin set up for Claude there. Everyone in the channel therefore gets identical access: Claude reaches whatever that account can reach, regardless of who is asking.

Neither kind replaces the other. A channel keeps working with its admin-attached Claude Tag connectors while members use their personal connectors for their own requests. Two colleagues in one channel share the same reach through the channel's Claude Tag connectors, but each one's reach through personal connectors stops at the limits of their own account.